Claude's web fetch tool has three example sizes that help with token planning. An average webpage of 10 kB uses approximately 2,500 tokens. A large documentation page of 100 kB uses approximately 25,000. A research paper PDF of 500 kB uses approximately 125,000. All three are approximate figures for typical content, and they show token use rising with the size of the item. Fetched content that joins the conversation context is charged at standard token costs on the Claude API.